Giving an Anthropic resource a different address in Terraform, with the same type and without archiving it, is the job of a `moved` block. Its limit is the type. If the new address uses another resource type, the plan stops and reports `Unable to Move Resource State`. A workspace going from `anthropic_workspace` to the beta type hits this limit in the Anthropic Terraform provider, and the procedure to follow instead is on the Terraform Registry reference page for `anthropic_beta_workspace`.